Deleting a session transcript is up to you in Claude Managed Agents (beta): until you do, it persists, because a session (a running agent instance) is a stateful resource. As for retention eligibility, only self-hosted Managed Agents under Legacy ZDR is excepted. Outside that case, the feature does not qualify for zero data retention, or ZDR.